**Does the MCP Inspector support sender-constrained tokens? I don't see it using them.**

It does, but the option is off by default and is set per server. The MCP Inspector can request DPoP-bound tokens (RFC 9449), as defined for MCP by the DPoP extension, which is experimental. Turn it on in whichever place you work:

| Where | How |
| - | - |
| Web | **Use DPoP (sender-constrained tokens)** in Server Settings → OAuth Settings |
| CLI | `--dpop` |
| mcpdo | `mcpdo connect --dpop` |
| TUI | **X** on the Auth tab |
| Catalog file | `"oauth": { "dpop": true }` |

Enabling it requests DPoP-bound tokens without guaranteeing them. An authorization server that ignores the DPoP proof and returns Bearer tokens is unaffected.